# Walkthrough: from listing response to verified file in Python

The metadata that the Claude API returns for a version of Anthropic's zero data retention (ZDR) eligibility list drives both the download and the integrity check. The code uses the Anthropic Python SDK, which sends the required `platform-efs-attestation-2026-11-05` beta on both requests, as the CLI also does.

```python
import hashlib
import anthropic

client = anthropic.Anthropic()

page = client.beta.user_profiles.eligibility_lists.list(
    policy="efs_edc_20261119",
    limit=1,
)

for version in page.data:
    file = client.beta.user_profiles.eligibility_lists.download(version.id)
    file.write_to_file("eligibility_list.csv")

    with open("eligibility_list.csv", "rb") as f:
        content = f.read()

    intact = (
        len(content) == version.file.size_bytes
        and hashlib.sha256(content).hexdigest() == version.file.sha256
    )
    print(version.id, intact)
```

The first call returns the newest version for the policy. Its response carries a `data` array and `next_page`, and the entry holds `type` (`eligibility_list`), `id`, `policy`, `created_at` and `file`. The `id` feeds the download, while `file.size_bytes` and `file.sha256` feed the comparison. When `intact` is false, whichever value differed, download the complete file again before using it.

Two errors read the same way on either call. A 403 says the credential lacks the needed role, which is developer or higher. A 503 calls for another try.

The saved CSV needs careful handling. Under your Agreement with Anthropic the list is confidential: use it solely to check eligibility, and share it only with colleagues in your organization who need it for that work. Matching happens on your own systems, with your tools or the account team's matching script, so no end-customer names go to Anthropic for this check.